Inference hooks record their denials in the compliance Activity Feed. Under this beta feature for Claude Enterprise organizations, a governed prompt is held until the organization's AI security server returns allow or deny, and each deny verdict then lands in that feed. Anthropic's announcement of August 5, 2026 states this of every denial, and the governed prompts come from claude.ai, Cowork, and Claude Code.